`Anthropic::VertexClient` and `Anthropic::BedrockClient`, two platform client classes in the Claude API Ruby SDK, each lose a constant in the SDK release for API version `2026-10-21`. The constant is `DEFAULT_VERSION`, and it is removed from both. Ruby code that names either of the following has to stop referring to it as part of the upgrade.

```ruby
# Removed in the release for 2026-10-21
Anthropic::VertexClient::DEFAULT_VERSION
Anthropic::BedrockClient::DEFAULT_VERSION
```